**Flagged session, but no email?**

*I thought every flagged session triggers an email. Risk detection on our self-hosted Claude Managed Agents server flagged one and my inbox is empty.*

Not every flag leads to an email, so look at the session's risk level.

| Level | Flagged | Email |
| --- | --- | --- |
| **High risk** | Yes | In the email after a daily check, if email is set up |
| **Medium risk** | Yes | None |

A **Medium risk** rating would explain the silence. For **High risk**, confirm that email is set up, and note that the message follows a daily check. A **High risk** session also counts toward automatic pause, the option that lets risk detection pause an agent, provided the session was created in the last 24 hours.